An unsuccessful on-demand compaction (Claude API beta `compact-2026-09-04`) still comes back as HTTP 200, but `content` is empty and there is no `compaction` block, the signed summary that success would deliver. In that case `stop_reason` is whatever the summarization call itself ended with:

- `max_tokens`: the summary was cut off
- `model_context_window_exceeded`: the summarization prompt had no room
- `refusal`
- `tool_use`
- `end_turn`: no text was produced